**Q: My Agent Skill's `SKILL.md` has grown to about 800 lines. Is that a problem, and do I have to delete content?**

It is longer than recommended. Keep the `SKILL.md` body under 500 lines for optimal performance. Once Claude loads that file, every token in it competes with conversation history and other context.

Nothing needs to be thrown away. Split the excess into separate files using progressive disclosure, meaning that `SKILL.md` acts as an overview pointing to detail files that are read only when a task needs them. A data Skill, for instance, could move domain material into `reference/finance.md`, `reference/sales.md` and `reference/product.md`. Those files consume no context tokens until they are actually read.